**Q: Our IT team says they removed our organization from the managed settings for Claude Code. I'm just a developer here. Is there anything left for me to do?**

Yes, one command. The final step of removing an Enterprise Admin Console organization from Claude Code's managed settings falls to each developer, who runs this in their terminal:

```
claude auth logout
```

It clears the sign-in to the organization that is left over on your computer. The command isn't limited to that one sign-in, though: it removes your other Claude Code logins as well. Admins who send out this instruction should mention that effect so that developers expect it.